**Protecting the cache and avoiding injection suspicion when prompting Claude Sonnet 5.5 for updates**

Keeping the prompt cache and preserved thinking intact during a long Claude Sonnet 5.5 session requires care with messages the agent-loop code has inserted: a reminder that was already sent stays in the history of subsequent requests. A second concern is volume. Text that the harness places after tool results too often can look to Claude Sonnet 5.5 like prompt injection, so two or three attempts are the limit when the silence continues. Both points apply to progress-update reminders, the short notes asking the model to tell the user what it is doing.